A developer building a recipe-suggestion app wants to try Claude API calls from her terminal. At her laptop she has a browser, but she also works over SSH on a remote development box that has none.

`ant`, the command-line tool for the Claude API, handles both cases with `ant auth login`. The command starts an OAuth flow in the browser against the Claude Console. Once it finishes, the CLI saves the credentials in the configuration directory, `$ANTHROPIC_CONFIG_DIR`, whose default location depends on the operating system.

On the remote box, she adds `--no-browser`. The CLI then prints the authorize URL for her to open elsewhere, and she pastes the code that comes back into the terminal.

```bash
# Laptop with a browser
ant auth login

# Remote host, or anywhere without a local browser
ant auth login --no-browser
```